An effort default of `high` on the Claude API, a June 2026 knowledge cutoff and base prices of $8 / $40 per million input and output tokens identify Claude Fable 5.2. At a quarter of that price, $2 / $10, with `medium` default effort and an October 2026 cutoff, the model is Claude Sonnet 5.6. Neither differs on always-on adaptive thinking, 1M context or the 128K synchronous output limit.